**Q: My understanding is that the in-house litigation-legal setup covers both where our files are kept and how we clear conflicts. Correct?**

Correct. Both come up in the Landscape pillar of the in-house path of `/cold-start-interview`, the setup skill of the litigation-legal plugin in Anthropic's claude-for-legal repository. On storage, the skill tells Claude to ask where matter documents live: filesystem, Drive, SharePoint, Box, Gmail, CLM (contract lifecycle management), DMS (document management system) or eDiscovery. Claude also asks for the default matter folder pattern and how documents get shared with outside counsel. On conflicts clearance, the questions are how your shop runs conflicts, who does it, and whether clearance is a hard block on matter intake or runs in parallel with it.